**Argo CD user here. Rolling back to an earlier revision is my usual escape hatch. Is it still safe once a Claude Enterprise MCP tunnel's connect token has been replaced?**

It depends on whether the Owner has revoked the old token. Argo CD installs follow the Helm instructions wherever Argo CD has none of its own. If you create the token's Secret yourself, `tunnel.connectTokenSecret` names the Kubernetes Secret that holds the connect token.

While the old token is active, going back is the planned fallback: if the new pods don't become Ready, set the old Secret name again and apply that change. After the Owner revokes the old token, don't roll back to any revision that names an old Secret, because that Secret holds a revoked token. Check the Secret name in a revision before you restore it.